Account, mailbox and reference information for digitized postal mail is covered in Claude by a group of eight tools. Four have names that begin with "list": `list_inboxes`, `list_folders`, `list_recipients` and `list_tags`. Three begin with "get": `get_current_user`, `get_inbox_overview` and `get_field_reference`. The last is `ping`. Each appears in the tool list of LZ Virtual Mail, the Claude Marketplace listing for LegalZoom Virtual Mail account holders.